Before the architects in her office add a tile and flooring tool to Claude, an IT administrator at a small design firm wants to know what it contains and which address it talks to.

The tool is the Flume plugin, listed in the Claude marketplace, and its "What's included" list shows two components. The first carries the plugin's own name, Flume, and it connects to `mcp.tryflume.ai`. That answers her question about the address. The second is `flume-search`, which is for use when someone wants to buy, source or price ceramic or porcelain floor and wall tile or vinyl flooring for any project in the US. She can record the plugin as those two parts: the Flume connection to `mcp.tryflume.ai` and `flume-search`.